A PDF, a plain text document or a custom content document can each serve as material that Claude points back to in its answers. Whichever format you send, the sequence on the Claude API is the same: documents go in with citing enabled, the API divides them into citable chunks, and Claude replies with references attached. These three stages make up the citations feature.